**`thinking` left out of a request with refusal fallback**

`thinking`, when absent from a request, is decided by the fallback model on a retry made by the Claude SDKs' client-side refusal fallback middleware (beta). The retry gets that model's default, and for Claude Opus 4.8 the default is no thinking. Putting adaptive thinking on the request keeps it:

```json
{"thinking": {"type": "adaptive"}}
```